**Connecting, narrowing a list and keeping output in the terminal Inspector**

A session with a server starts on `c` and ends on `d`. When a list is too long to scan, `/` starts a filter, which you then keep by pressing `Enter` or drop by pressing `Esc`. For more room to read, `+` expands the details pane to the whole screen. Getting a value out of a details dialog works in two ways: copy it with `y`, or write it to a file with `w`, the same key that stores a tool's result. All of these are keybindings of the MCP Inspector TUI, launched with `--tui`.